`search_trials` is the primary discovery tool of the ClinicalTrials.gov connector for Claude. It finds trials by condition (such as "diabetes" or "lung cancer"), by intervention (a drug or treatment name), by location (city, state or country) and by sponsor. It also filters on recruitment status, with values such as RECRUITING and COMPLETED, and on development phase, from PHASE1 to PHASE4. The tool supports Boolean operators and medical synonym expansion.